`x-zm-signature`, `x-zm-request-timestamp` and `content-type` are the three headers present on every Zoom Team Chat webhook, according to the Zoom plugin's Webhook Architecture guide. The first holds the signature used for verification and begins with `v0=`. The second is a Unix timestamp. The third is set to `application/json`.

```javascript
{
  'x-zm-signature': 'v0=abc123...',          // Signature for verification
  'x-zm-request-timestamp': '1234567890',    // Unix timestamp
  'content-type': 'application/json'
}
```